**Keeping searches out of a linked archive**

Chidi, a data analyst, has a symlink named `data` in his project that leads to `/mnt/archive`, a large store of old exports. He doesn't want Claude Code searching there. His first attempt, a `Grep(data/**)` deny rule, changed nothing.

The right tool is a `Read` deny rule. Claude Code checks file permissions against `Read(path)` and `Edit(path)` rules, and it accepts a `Grep` or `Glob` rule with a path like his without matching searches against it.

Grep and Glob, Claude Code's search tools, search the directory that their `path` argument resolves to through symlinks, and Claude Code applies `Read` deny rules to that resolved directory. Chidi denies the real location, using `//` for an absolute path:

```text
Read(//mnt/archive/**)
```

When Claude passes `data` as the `path` argument, it resolves to `/mnt/archive`, where the rule applies.